A new analyst, Sun-hee, has watched @Claude answer questions in her team's channel. She opens a one-on-one chat with it to ask for morning meeting briefs, sends her request, and gets no reply. She resends it twice and assumes she worded it badly.

Direct messages (DMs) with Claude Tag have two conditions that wording can't change. They use a Claude account of the person's own in the organization, so Sun-hee needs one in her name. An Owner can also turn DMs off for everyone in the organization. Leaving out the @-mention is fine, because it is optional in a DM.

When Claude does not answer in a DM, the step to take is to ask the admin. Sun-hee can tell hers that she wants to set up a meeting-prep routine and ask whether she has an account and whether DMs are on.